**Two views of the same flow: OAuth for the Zoom Team Chat API**

The Zoom plugin in the anthropics/knowledge-work-plugins repository, a partner-built Claude plugin, describes Team Chat OAuth twice in its setup example. One description is a general five-step summary. The other is an in-app web flow, recommended for browser demos because keeping everything inside the app avoids manual copy/paste mistakes. The table aligns them by stage.

| Stage | General summary | In-app web flow |
|---|---|---|
| Start | Not described | The user clicks **Connect Zoom User** in the UI. |
| Authorization | Redirect the user to the Zoom authorize URL. | The backend returns `https://zoom.us/oauth/authorize` with a generated `state`, and the browser is redirected to the Zoom consent screen. |
| Return | Receive a `code` at the redirect URL. | The callback route validates `state`. |
| Exchange | Trade the `code` for an `access_token` and a `refresh_token`. | The callback route exchanges the `code` at `https://zoom.us/oauth/token`. |
| Storage | Store the tokens per user. | The callback page stores the token in app storage and redirects back to the app. |
| Expiry | Refresh the access token when it expires. | Not described |

The in-app version adds the entry button, both endpoint URLs and the `state` value, which the backend generates at the start and the callback checks before the exchange. The general summary is the one that names both tokens and includes the refresh step, so a developer building the browser demo still takes the refresh step from the summary.